**Q: I tried allowing a claude.ai connector in Claude Code by putting `{ "serverName": "claude.ai Slack" }` in `allowedMcpServers`. The same string is fine in the denylist. What's the correct way?**

The two lists validate names differently. In `allowedMcpServers`, `serverName` is limited to letters, numbers, hyphens, and underscores, so a display name containing a dot or a space doesn't qualify. `deniedMcpServers` accepts any non-empty string without leading or trailing whitespace.

For a claude.ai connector that Claude Code fetches itself, allowlist it with a `serverUrl` entry, which matches a remote server URL exactly or with `*` wildcards. Connectors that a cloud host delivers to self-hosted sessions are a different case. They need the entries Anthropic lists under "Connector traffic leaves your network" instead.